The `inputSchema` of a Model Context Protocol (MCP) `Tool`, the JSON Schema describing the tool's parameters, is not limited to `properties` and `required`. In the 2026-07-28 schema, any JSON Schema 2020-12 keyword may appear alongside the mandatory root `type: "object"`. That covers the composition keywords `oneOf`, `anyOf`, `allOf` and `not`, the conditional keywords `if`/`then`/`else`, the reference keywords `$ref`, `$defs` and `$anchor`, and all other standard validation or annotation keywords. With composition keywords, `properties` stays at the root and branches hold only presence assertions such as `required`.